**Linking Claude to Google tools or GitHub with the HIPAA configuration applied**

Connecting Claude to Gmail, Google Drive, Google Calendar, GitHub or a custom tool is possible under the HIPAA configuration, but never with protected health information (PHI). The configuration is the Claude Enterprise setting that covers local Claude Code and Cowork sessions under Anthropic's Business Associate Agreement (BAA), and its coverage excludes these links even once enabled. They are the connectors and the built-in GitHub integration, and an Owner enables them one at a time under Organization settings > Connectors.